**The team changed its invoicing process and dropped the old expense process entirely. Each has an Agent Skill that still passes evals. Leave them alone?**

Both need action, because workflow changes count as well as scores. In the iterate-or-deprecate step of the enterprise Skill lifecycle, a Skill is updated when its workflow changes or its evaluation scores decline. It is deprecated when evaluations consistently fail or its workflow is retired.

So update the invoicing Skill to match the new process, and deprecate the expense Skill, whose workflow no longer exists. The revised invoicing Skill is a new version, and it must pass the full evaluation suite before promotion. A subset of the tests doesn't meet that requirement.